**Which Claude tools have their stored data under CMEK? I need the full list.**

On Claude Platform, customer-managed encryption keys (CMEK) encrypt the data that these tools store at rest:

- Web search and web fetch
- Code execution, bash, and text editor
- Computer use and browser use
- Structured outputs
- MCP connector (beta)
- Advisor tool (beta)
- Context management (beta)

Two limits apply. Coverage is for data at rest, so data that isn't at rest or that has a time to live (TTL) shorter than 24 hours uses Anthropic's key. Also, structured outputs are turned off in CMEK organizations when used with Claude Fable or Claude Mythos models.